**Q: How does the contact-research skill decide which fields to pull? And will it call a lead "hot" or "cold"?**

The Common Room contact-research skill works in two calls. It first has Claude call `commonroom_get_catalog` to learn which Contact properties this particular workspace has. Then it calls `commonroom_list_objects`, passing only the `properties` the question needs rather than everything available. On lead scores, the answer is no: for the `leadScores` property the skill's instruction is to report the raw score or percentile, never a label. You get the number itself, not a word standing in for it.